An internal code-review agent at a mobile app company clones repositories and calls external tool servers that use OAuth. The developer who hosts the agent server needs to know which hosts these integrations add to its outbound traffic.

In self-hosted Claude Managed Agents, each of these destinations is one that the operator permits. The server connects to:

- The MCP servers that she allows.
- The Git hosts that she allows, for the repositories that sessions use.
- The OAuth authorization servers that she lists for workload authorization grants.
- The token endpoints that those authorization servers name, on hosts in `mcp.allowed_hostnames`.
- The token endpoints that refresh `mcp_oauth` vault credentials, if their hosts are in `mcp.allowed_hostnames`.

Both kinds of token endpoint depend on the `mcp.allowed_hostnames` setting. If a tool server's token endpoint sits on its own host, she adds that host to the setting so that the server can reach it.